Ravi works in a deeply nested project and keeps mistyping long paths when he points the assistant at his code. He has also been sending one message per file, assuming that is the limit.

Claude Code's `@` references, which include files in the conversation, deal with both annoyances. Typing `@` opens a suggestion menu, and pressing Tab completes the path, so Ravi doesn't have to spell it out. The path itself can be relative or absolute.

A single message can also reference several files. To look at two modules together, he can write one prompt:

```text
Explain the logic in @file1.js and @file2.js
```

Each file is included when it fits the Read tool's token limit, 25,000 tokens by default, and a text file larger than 256KB is left out.